The hookify plugin's getting-started flow begins by creating a first rule:

```
/hookify Warn me when I try to use rm -rf
```

Next, the user asks Claude to run `rm -rf /tmp/test` and should see the warning. The rule is then refined by editing `.claude/hookify.warn-rm.local.md`. More example rules are available in the `${CLAUDE_PLUGIN_ROOT}/examples/` directory.